Two freelance developers share an office. One writes TypeScript and is building an assistant that fills in web forms for a florist. The other writes Python and wants Claude to operate a desktop invoicing program. Each asks whether Anthropic's SDK in their language has a ready starting point.

Both have one. As announced on October 7, 2026, Anthropic's Python and TypeScript SDKs each include a class for the browser use tool and a class for the computer use tool. All of these classes are in beta, and they are meant for developers who build on those two tools.

The florist's project runs in a browser, so its developer picks the browser use class in the TypeScript SDK. The invoicing project controls a desktop, so its developer picks the computer use class in the Python SDK.